**Improving retrieval quality with Voyage embeddings**

Retrieval quality in a search system built on Voyage AI embeddings can be enhanced by declaring, at encoding time, whether each text is a query or a document. That is the recommendation of the Claude Cookbooks embeddings guide from Anthropic for retrieval and search use cases. Vectors produced with the declaration remain compatible with vectors produced without it, the guide notes. The declaration is made by passing `query` or `document` to the `input_type` argument.